The new version of Claude projects, in public beta on Team and Enterprise plans, has two prerequisites. Chat and Cowork unified must be on in Organization settings > Capabilities, and Claude Code cloud sessions must be turned on as well. On Team plans, Chat and Cowork unified turns on by default on December 1, 2026, unless an admin chose "Keep disabled."